Working from an old tutorial, the developer of a wine-cellar tracking app looks for "Claude on Vertex AI" in Anthropic's current documentation and finds two similarly named Google Cloud entries. Which one continues the tutorial?

The match is "Claude Models on Google Cloud (Google managed)". That is the name now used for Claude on Google Vertex AI, which Google operates as part of Google Cloud's Agent Platform. Its client is `AnthropicVertex`, and it has its own endpoints, request format and feature set.

The other entry, "Claude Models on Google Cloud (Anthropic managed)", is a separate product: the Claude API, operated by Anthropic and reached through a Google Cloud project. The words in parentheses say who runs the service, so a developer who stays with the Vertex AI tutorial follows the Google managed pages and leaves the Anthropic managed instructions aside.